**A large loop allowance does not widen each request**

Giving a Claude Opus 5.6 agent a generous token total for the whole task still leaves every individual request bounded by its own hard cap. Thinking and acting both have to fit inside that cap. For loops that use the beta `task_budget` setting of the Claude Messages API (`task-budgets-2026-03-13` header) at `xhigh` or `max` effort, where effort sets reasoning depth per step, the guidance is 64k tokens or more per request. The parameter that carries this per-request figure is `max_tokens`, which is independent of the budget.